`"drop_block"` and `"error"` are the values to choose between for `prefix_mismatch_behavior`, the Claude API field covering thinking blocks whose signature no longer matches the conversation sent. It concerns models with preserved thinking, such as Opus 5.5 and later. With `"drop_block"`, the reasoning after the edit point is lost but requests keep being served, which makes it a production stopgap. With `"error"`, the request fails loudly, which suits a harness where a mismatch can only mean a bug. Keep `"error"` out of production while a measured cause is unfixed.